Making a Claude profile public lets other people see its owner's achievements. An owner who would rather not display one of them can take it out of view by opening their achievements and choosing the option named "Hide from your profile." The Claude profile feature is an Ultra plan beta that Claude Mobile doesn't offer, and public visibility requires a Pro, Max, or Ultra plan.